A genealogy society has scanned its parish registers into PDFs and wants members to query them through Claude. Most volumes are around 200 MB, one bound set came out at 640 MB, and the whole collection comes to roughly 300 GB.

Storing the volumes is a job for Claude Platform's Files API, where a file is uploaded once and then referenced by `file_id` in Messages API requests. Two limits apply. Each file can be 500 MB at most, so the 640 MB set is too big as one upload and has to be divided. Total storage is capped at 1 TB per organization, which the 300 GB collection fits within.

Nothing clears itself by default: a file persists until it is deleted or until its optional expiry arrives. These uploads aren't possible on Amazon Bedrock or Google Vertex AI, where the Files API is unavailable.